Two explanations for a cracked casting look equally plausible to a foundry's quality technician, and she is under pressure to pick one before the afternoon meeting.

The root-cause-capa skill in Anthropic's Claude for Manufacturing plugin does not force that choice. Step 4 ranks the candidate causal chains (step-by-step explanations of how the defect arose) by evidential strength. Where two are supported equally, it presents both, because a stated tie is a real finding and it names the test that would settle it.

Each candidate also carries two tests. The Confirm test is what would confirm it, and the Kill test is what would rule it out. These go on separate lines and are never merged into a phrase such as "confirm or kill by re-measuring".